**Q: Got an expert network call tomorrow. What would Anthropic's dd-meeting-prep skill suggest asking?**

The dd-meeting-prep skill, found in the private-equity plugin of the anthropics/financial-services GitHub repository, offers five questions for an expert network call during due diligence:

- "How do you view [company]'s positioning in the market?"
- "What are the secular trends driving this space?"
- "Who are the strongest competitors and why?"
- "What risks should an investor be aware of?"
- "If you were buying this business, what would you diligence most carefully?"

The bracketed word in the first question is replaced by the target company's name. Together the five cover market position, trends, competition, investor risks and the expert's own diligence priorities as a hypothetical buyer.